Editing an `agents` object, an `mcpServers` object, settings or a tool list after handing it to the Claude Agent SDK for TypeScript has no effect on the session, as of version 0.3.349. The values need to be final at the time of the call, because that release made three functions take copies of what a session is sent: `query()`, `startup()` and `prewarm()`.